**Finding the right tool name in CKAN MCP Server**

CKAN MCP Server is an MCP server for working with open data portals built on CKAN. Its Claude marketplace listing names 20 tools without describing each one, so this guide sorts thirteen of them by the words in their names.

*When the question is about portals or the catalog as a whole,* the names to look at are `ckan_find_portals`, `ckan_status_show` and `ckan_catalog_stats`.

*When the goal is locating datasets,* two names point that way: `ckan_package_search` and `ckan_find_relevant_datasets`.

*When a particular package or a set of resources is wanted,* the candidates are `ckan_package_show` and `ckan_list_resources`.

*When the work involves tabular data,* the DataStore tools apply. The listing presents DataStore queries as the means of tabular data analysis, and two tools carry that name, `ckan_datastore_search` and `ckan_datastore_search_sql`. Only the second has SQL in its name.

*When the query is a SPARQL one,* the server has a separate tool called `sparql_query`. It is not named as part of the DataStore pair.

*When quality is the concern,* there is a pair whose names share the label `mqa`: `ckan_get_mqa_quality` and `ckan_get_mqa_quality_details`. The second adds `_details` to the name of the first.

*When datasets are to be analyzed,* the list includes `ckan_analyze_datasets`.

The seven tools left out of this guide have names that refer to organizations, groups or tags.